Requests for reports reach Mei-Ling, an operations coordinator at an events agency, as tickets in Asana, while a sister office logs the same kind of work in Jira. She asks whether both offices can link their ticket system to the same data plugin.

For the Data Analyst plugin in Anthropic's knowledge-work-plugins GitHub repository, these tools belong to the project tracker category, which the plugin's files write as the placeholder `~~project tracker`. The included server is Atlassian (Jira/Confluence), and that covers the sister office. Linear and Asana are listed as other options, so Mei-Ling's office would connect an MCP server, the server that links a tool to the plugin, for Asana. Both arrangements are possible because the plugin describes workflows by category and any MCP server in the category works.